**My role has `aws-external-anthropic:RegisterKey`, so I assumed I could also attach my KMS key to a workspace on Claude Platform on AWS. What else does it need?**

`RegisterKey` is the permission for adding a key. Attaching a customer-managed encryption key (CMEK) to a workspace needs different grants on the IAM principal you sign in with:

- `aws-external-anthropic:UpdateWorkspace` or `aws-external-anthropic:CreateWorkspace`
- `kms:DescribeKey`, `kms:Encrypt`, and `kms:Decrypt` on the key

Either workspace action satisfies the first item, and all three KMS actions belong to the second. If you also want to choose the key from a list, add `kms:ListKeys` alongside `kms:DescribeKey`. Picking from a list is optional, so you can leave `kms:ListKeys` out if you don't need it.